Bookmarks have piled up in the browser of a developer who builds scheduling software for community theaters. Some point to Claude tutorials, some to sample code, and one was supposed to be a model-readable version of the docs. He wants a single link to pin in the team chat that leads to all of it.

The Claude Platform documentation has a page that gathers these, titled "Additional resources":

```
https://platform.claude.com/docs/en/about-claude/additional-resources
```

It collects two groups. The learning resources are Quickstarts, Courses, the Claude Cookbook, the use case guides and the Glossary. The second group holds documentation formats optimized for AI ingestion, that is, material prepared for a model to read: the API primer for Claude ingestion and llms.txt. Pinning that one address gives his teammates a path to material for people and material for models.